The **Sign up** button on the Claude Platform on AWS service page in the AWS Console opens a page with three sets of terms: Anthropic's End User License Agreement, the AWS Privacy Notice, and the AWS Customer Agreement. Review them, select the agreement checkbox, and click **Continue**. A **Sign-up in progress** banner then appears. Remain on the page, because AWS takes a few minutes to handle the AWS Marketplace subscription and then redirects you automatically.